`Path.resolve()` and `is_relative_to` together confine a file path taken from a Claude API tool input. That path is untrusted model output and can escape the project through `..`, an absolute path or a symlink.

```python
ROOT = Path.cwd().resolve()

target = (ROOT / args["path"]).resolve()
if not target.is_relative_to(ROOT):
    tool_results.append({"type": "tool_result", "tool_use_id": block.id, "is_error": True,
                         "content": "path escapes the project root"})
    continue
```

This Python check runs before any write. A path that passes goes to the tool in its resolved form, `str(target)`.